Getting from a streamed Claude Managed Agents event to printable agent output takes several steps in Java. The event must be an agent message, the message holds a collection of content blocks, a block may offer a text block, and the text block holds the string. The Anthropic Java SDK's beta API names these steps `isAgentMessage()`, `asAgentMessage().content()`, `block.text()` and `textBlock.text()`.

```java
if (event.isAgentMessage()) {
    event.asAgentMessage().content().forEach(block ->
        block.text().ifPresent(textBlock -> System.out.print(textBlock.text())));
}
```

Blocks whose optional is empty print nothing.